Someone on the sales team reports a choppy call, and a network engineer wants to find that call in Zoom Phone, read its details and check its quality data. Three Dashboard endpoints of the Zoom Phone API fit those steps.

```
GET /phone/metrics/call_logs                listCallLogsMetrics
GET /phone/metrics/call_logs/{call_id}      getCallLogMetricsDetails
GET /phone/metrics/call_logs/{callId}/qos   getCallQoS
```

The first lists call logs, the second gets call details from the call log, and the third gets the call's QoS, meaning quality of service. One inconsistency matters when he writes path templates: the details path spells its parameter `call_id`, while the QoS path spells it `callId`. The spellings are recorded this way in `skills/rest-api/references/phone.md` of the partner-built Zoom plugin in Anthropic's knowledge-work-plugins repository, whose paths are generated from the official Zoom API Hub `paths` object.